None of the workshop's existing exercises resemble what Daniel does all day, which is scheduling volunteers for a food bank. He has been bending one of them toward his problem by overwriting its prompt and data, and now the original exercise is barely recognizable.

In the `anthropics/agent-sdk-workshop` repository, Daniel can instead create a sixth breakout for his own use case. A breakout is a folder under `02-breakouts/` with a `config.py` file for tools and prompt and a `data/` folder for JSON. The detailed procedure is in the recipe `extend/add-a-breakout.md`. The short version begins by copying the template to a new folder:

```bash
cp -r extend/_template 02-breakouts/my-agent
```

After that he edits the copy's `config.py`, adds his volunteer schedule as JSON in its `data/` folder, and runs `./workshop breakout my-agent`. His edits go into the new folder rather than into someone else's exercise.